A business school lecturer is assembling a class on vendor selection and wants a case in which a buyer named a supplier's values, and not only product performance, as a reason for its choice.

She finds one in Anthropic's case study on micro1, a recruiting company whose platform uses Claude to conduct technical interviews. Sydney Levin, Head of Partnerships at micro1, said: "We really value Anthropic's commitment to ethical standards as a safety-minded research company." The case study presented this as the last of three factors behind micro1's selection of Claude after it evaluated multiple AI models: Claude's ethical foundation aligned with micro1's values. The other two factors were Claude's understanding of technical concepts and a straightforward implementation. For the lecturer's discussion, the quotation shows a partnerships executive pointing to the maker's standards as part of the decision.